**Q: I'm new to open source. I only want to fix some documentation in Claude for Legal, so that wouldn't be a "Contribution" under the CLA, would it?**

It can be one. The Claude for Legal Individual Contributor License Agreement v2.2 defines a "Contribution" as any original work of authorship that you intentionally submit to Anthropic, PBC for inclusion in, or documentation of, any of the products Anthropic owns or manages. Documentation is named directly, and modifications or additions to an existing work are included, so an edit to existing text isn't outside the definition just because it is an edit. The products that Anthropic owns or manages are together called the "Work" in the agreement.